Deleting a whole Claude Tag bundle is not an operation that the bundle resource in anthropic-sdk-rust, Anthropic's Rust SDK, provides. A bundle's credentials, domains and targets each have a `delete` method, but the bundle itself does not. What Rust code can do with bundles is make one, look one up, modify one and enumerate them. These four actions are `create`, `retrieve`, `update` and `list` on the beta accessor `client.beta().organization().claude_tag().bundles()`.

```rust
// params is a BundleUpdateParams; awaiting returns BetaClaudeTagBundle
client.beta().organization().claude_tag().bundles().update(params).await
```